**Three workflow limits in the self-hosted Claude Managed Agents settings file, and I can't tell which to lower. Quick guide?**

Pick by goal. A workflow run is the background execution of an agent-written script that starts many agents (dynamic workflows, beta).

- **Smaller budget overrun:** when a session hits its budget, each running agent finishes its current model request, so let fewer agents work at once. `workflows.max_live_threads_per_run` sets that for each new run, and `workflows.max_live_threads` sets it for all of a session's runs.
- **Smaller runs:** lower `workflows.max_agents_per_run`, the number of agents that each new run can start. By default a run can start 1,000.

After editing the settings file, apply the change. These limits supplement session budgets, which clients should still set.